`tres-report-advisor`, part of the TRES Finance plugin for Claude Code, recommends which TRES Finance report fits a given goal. The goals it addresses are month-end, audit, tax and reconciliation. Beyond naming the report, the skill points users to the right tabs and columns and to the right export API types.